**`id` in delete responses and Claude Tag support (Rust SDK)**

The `id` field of delete responses was deprecated in stages in the Anthropic SDK for Rust, in favor of ID fields named after the resource. Version 0.3.0 (2026-12-18) made the change for Claude Tag delete responses, and version 0.4.0 (2026-12-21) extended it to more delete responses. Claude Tag support grew again in version 0.5.0 (2026-12-22), which added creating and renaming Claude Tag Bundles, plus support for Claude Tag Bundle credentials and domains.